After Claude builds and analyzes a repair-sales workbook, a bike shop owner types a second question. The app's developer is unsure what history to resend.

For a follow-up with Agent Skills (here Anthropic's `xlsx` Skill, run through the code execution tool) in the Claude Messages API, three messages go out: the original user message, an assistant message made from the earlier response's text blocks joined with `"\n"`, and the new question. The reused container ID carries the execution state. In the Python SDK, with `response1` as the first reply:

```python
response2 = client.messages.create(
    model="claude-opus-5-6",
    max_tokens=4096,
    container={
        "id": response1.container.id,
        "skills": [{"type": "anthropic", "skill_id": "xlsx", "version": "latest"}],
    },
    messages=[
        {"role": "user", "content": "Create a sample repair sales dataset and analyze it"},
        {"role": "assistant", "content": "\n".join(b.text for b in response1.content if b.type == "text")},
        {"role": "user", "content": "Which month sold the most?"},
    ],
    tools=[{"type": "code_execution_20250825", "name": "code_execution"}],
)
```

The `skills` list and the code execution tool are sent again along with the ID.